After a team reorganization, Ingrid, an IT administrator at a publishing house, finds that one identity rule is still attached to a workspace it no longer belongs with. She wants to detach that single workspace.

The Claude API removes a workspace from a federation rule with a DELETE request whose path holds two IDs, the rule's and the workspace's:

```
DELETE /v1/organizations/federation_rules/{federation_rule_id}/workspaces/{workspace_id}
```

Ingrid fills in `{federation_rule_id}` and `{workspace_id}`. She can review the rule's workspaces beforehand with GET on `/v1/organizations/federation_rules/{federation_rule_id}/workspaces`. The DELETE requires an OAuth access token with the `org:admin` scope, from `ant auth login --scope org:admin` or a workload identity federation rule. Admin API keys are refused by this endpoint.